To call a beta version of Claude's computer use tool (`computer_20251124` or `computer_20250124`) from an SDK, two things are needed: the request goes through the beta namespace rather than the standard client, and the version's beta header is supplied. Adding the bash or text editor tool to that request creates no further header requirement, since only computer use depends on it. The place to supply the header is `betas`, spelled `Betas` in C# and Go, `.addBeta()` in Java, and `.add_beta()` in Rust.